**Is JSON Schema an Anthropic format?**

I assumed the schema format for Claude API tools was something Anthropic invented for its models, so I've been looking for a Claude-specific spec. Is that right?

**Answer:** No. JSON Schema isn't specific to AI or to tool calling. It is a widely used data validation specification that has been around for years. The AI community adopted it because it is a convenient way to describe function parameters and to validate data. When you define a tool for the Claude API, you use JSON Schema to describe the arguments that your function accepts, so any earlier experience you have with it from validation work is experience with the same specification.